**Q: Bond tools in Claude's LSEG Connector: which ones?**

Five tools in the Claude marketplace listing for the LSEG (London Stock Exchange Group) Connector relate to bonds and fixed income:

- `bond_price`
- `bond_future_price`
- `fixed_income_bond_reference`
- `fixed_income_risk_analytics`
- `yieldbook_scenario_calculation`

The first two are named as pricing tools, one for bonds and the other for bond futures. Two more carry the `fixed_income_` prefix and are named for bond reference and risk analytics. The last, `yieldbook_scenario_calculation`, is named for scenario calculation. The listing gives the tool names without individual descriptions, so these roles are read from the names themselves.